`data.session_id` and `data.vault_credential_id` are resource ID fields on Claude Managed Agents webhook events, and `data.type` decides which one to read. A `session.status_idled` event is handled through `data.session_id`. A `vault_credential.refresh_failed` event is handled through `data.vault_credential_id`, which suits an on-call alert. In this Python example (beta SDK methods), `alert_oncall` is your own function:

```python
data = event.data
match data.type:
    case "session.status_idled":
        session = client.beta.sessions.retrieve(data.session_id)
    case "vault_credential.refresh_failed":
        alert_oncall(data.vault_credential_id)
```